**Making a memo address your facts**

A research memo is more useful when it applies the law to the actual situation than when it summarizes doctrine generally. Claude Cowork can do that once it has three things together in one local folder: the request, the facts and an earlier house-format memo. Claude takes its inputs from there and saves the new memo in the same place. That location is the working folder, selected through **+ Add folder** in the Claude desktop app.